**Who controls the life of an MCP group**

SEP-2149 (MCP Group Governance and Charter Template) is a Final process proposal created 2025-01-15 and preserved as the design was accepted, without subsequent changes. It assigns each turning point in the life of a Model Context Protocol (MCP) group to specific roles. The groups are Working Groups (WGs), headed by Leads and producing deliverables, and Interest Groups (IGs), headed by Facilitators and devoted to discussion. Core Maintainer and Lead Maintainer are org-wide contributor roles.

An IG begins on Discord. The proposer completes the creation template in the `#wg-ig-group-creation` channel, and a Core Maintainer reviews it. Sponsorship is the threshold: at least two Core Maintainers, or one Lead Maintainer, must sponsor both the IG and its Facilitator(s). The charter comes after that, when the sponsored Facilitator(s) organize the group and write it.

Once a charter exists, the group cannot rewrite it alone. For WGs and IGs alike, an amendment is proposed by a Lead/Facilitator or a Core Maintainer and needs the approval of Core Maintainers.

Retirement differs by group type. For a WG, the WG Lead or a Core Maintainer puts forward a proposal with a rationale, and a Core Maintainer or Lead Maintainer must approve it. WGs are also retired in two other situations: when they have had no active work for a sustained period, and when every planned deliverable is complete. For an IG, Core Maintainers or Lead Maintainers may retire the group when it is no longer active or needed.

The closing steps are shared. A retired group of either type has its documentation archived and its channels marked inactive.